Felipe wants consultants to see a running estimate above the message box in Claude Desktop on 3P (third-party mode). His first script showed $0.00 whenever the figure was absent, which misled people.

A `sessionStatusLine` program (since version 4.4212.0) receives one JSON line on standard input:

```json
{"session_id": "…", "model": {"id": "…", "display_name": "…"}, "cost": {"total_cost_usd": 1.24}}
```

Fields with no value are left out. The `cost` field holds only the session's estimated cost in USD, while `inferenceModelPricingEnabled` is on, and is for display only. A missing `cost` means no estimate, not 0. His Python script should say so:

```python
#!/usr/bin/python3 -I
import json, sys

data = json.loads(sys.stdin.readline())
usd = data.get("cost", {}).get("total_cost_usd")
print("No estimate" if usd is None else f"Estimated ${usd:.2f}")
```

File paths must not be built from these values, so Felipe drops his idea of a log file named after `session_id`.